**Briefing: how Jane Street measured Claude Fable 5.1**

*The firm.* Jane Street trades globally and develops its own models, strategies and systems for pricing and trading many kinds of financial instruments. Anthropic's case study of the firm, titled "Frontier intelligence a trading firm can trust," ties its competitive edge to how good and how fast its quantitative research is.

*The method.* Jane Street runs internal evaluations of AI agents. The reference point is work that the firm's own engineers have already done, and an agent's output is graded against that work on three criteria: quality, accuracy and trustworthiness.

*The need for a new test.* Model capability climbed quickly on these evaluations. Models that had once passed just 1% of the tests eventually outgrew them, and Jane Street responded by building a harder agentic coding evaluation.

*The result.* On that harder internal evaluation, Claude Fable 5.1 improved on the score of Claude Fable 5 by 32%.

*The firm's own reading.* Craig Falls, Head of Quantitative Research at Jane Street, compared the model with two others: "In internal benchmarks, Claude Fable 5.1 solves more of our coding problems than Fable 5 or Opus 5, and achieves state of the art on trading intuition." Both the 32% figure and Falls's comparison come from Jane Street's internal testing.